A video-captioning product runs on Claude Models on Google Cloud (Google managed), and its infrastructure engineer wants to point a project at a different bucket from a deployment script. The script carries a Console Admin API key, and API keys have already been granted the exception for sensitive actions.

Encryption keys and buckets are set with the `data_controls` requests, for a project or for one user profile:

```text
POST /v1/organizations/providers/google/projects/{project_number}/data_controls
POST /v1/user_profiles/{user_profile_id}/providers/google/data_controls
```

A Console Admin API key can't send either one, even with **Allow API keys to perform sensitive actions** on, because it doesn't belong to a user or service account.

An access token is the credential to use. The project request takes the `org:admin` scope, while the user profile request needs `user:developer` or `workspace:developer` instead. If the deployment tool takes only an API key, the engineer uses a personal key or service account key scoped to the organization.